# Design note: producing many PDFs with Claude Skills

**Scope.** A Jupyter notebook generates a set of simple receipts with Anthropic's `pdf` skill. It calls the Claude API through `client.beta.messages.create()` in the Anthropic Python SDK, on `claude-sonnet-4-6`, with the Skills beta (`skills-2025-10-02`). The choices below rest on the recommendations in the October 2025 Claude Cookbook introduction to Skills.

**Waiting time.** One simple PDF typically needs 1-2 minutes. A cell that shows `[*]` during that period is still running, and users of the notebook should be told to wait for it.

**Skill version.** The design requests `"latest"`, because that version of an Anthropic skill is automatically optimized:

```python
container={"skills": [{"type": "anthropic", "skill_id": "pdf", "version": "latest"}]}
```

**Container reuse.** The `container` parameter names the skills for a request, and a response provides a `container.id`. Later requests use the `container.id` from a previous response, which avoids reloading skills and saves tokens.

**Grouping of work.** Where possible, several receipts are created within one conversation and not in separate ones.

**Prompt content.** Each prompt states the items, the totals and the desired formatting. Clear instructions lead to fewer iterations, which is the reason specificity counts as a token optimization.

**Rate limits.** A run with many files may meet Claude API rate limits. Three responses are available, and the design uses them as follows:

1. Retries follow exponential backoff, meaning that the wait grows longer after each failed attempt.
2. Multiple files are handled with batch processing.
3. If limits remain too low for the workload, the team considers upgrading its API tier, which provides higher limits.